**The newer release's `.env` and Helm values as the place to look**

The newer release's `.env` is where to read `CMA_SANDBOX_WORKSPACE_KEEP` when a self-hosted Claude Managed Agents restore is a rollback, since the old release's files can omit the workspace retention value or carry an older one. For `dispatcher.retentionDays`, run this for each release of the sandbox chart:

```
helm get values <release> --namespace <namespace>
```

A temporary `0` from a pause, rollback, or restore isn't the usual value, so note what preceded it. Note `0` for a value you can't find, unless you're sure nobody set one.